Retrieving an eDiscovery document, viewing its history or downloading it is done from Claude with `get_document`, `get_document_history` and `download_document`. Analysis is served by `analyze_domains`, `assess_data` and `export_data_assessment`, while reporting has `generate_report`. This group of seven belongs to the tool list of Epiq Discover, the Claude marketplace listing built for the Epiq Discover platform.